`maxTokens:`, `messages:` and `model:` are named parameters in an Anthropic PHP SDK call to `$client->messages->create(...)`. The `messages:` argument is an array of entries shaped `['role' => ..., 'content' => ...]`, and `model:` takes a value such as `Model::CLAUDE_OPUS_5_6` from `Anthropic\Messages\Model`. The SDK uses named parameters for optional arguments, and any parameter that has a default value must be set by name, not by position.

```php
use Anthropic\Messages\Model;

$client = new Client();

$message = $client->messages->create(
    maxTokens: 1024,
    messages: [['role' => 'user', 'content' => 'Hello, Claude']],
    model: Model::CLAUDE_OPUS_5_6,
);
```